**No handwritten schema needed in Java**

Describing the shape of Claude's reply in Java takes a class, since the Claude Java SDK derives the JSON schema from it and aligns that schema with the JSON Schema subset supported by structured outputs. The request below asks Claude Opus 5.6 for up to 2048 tokens and switches off the SDK's local schema check through the second `outputConfig` argument. Because the builder received `BookList.class`, the result is a `StructuredMessageCreateParams<BookList>`.

```java
import com.anthropic.core.JsonSchemaLocalValidation;

static class BookList {
    public List<String> books;
}

void main() {
    StructuredMessageCreateParams<BookList> createParams = MessageCreateParams.builder()
        .model(Model.CLAUDE_OPUS_5_6)
        .maxTokens(2048)
        .outputConfig(BookList.class, JsonSchemaLocalValidation.NO)
        .addUserMessage("Name several well-known science fiction novels.")
        .build();
}
```